**Telemetry destinations: which credentials can change them**

Telemetry destinations, where Claude Platform sends its OpenTelemetry export, can only be viewed and tested with API keys from the Claude Console, as of December 9, 2026. The limit includes Admin API keys. Adding, changing, disabling, or deleting a destination takes one of three routes: use the Console, sign in to the `ant` CLI as an admin, or use a service account's `org:admin` token. With a sign-in or a token, leave `ANTHROPIC_API_KEY` unset.